**Transcript and Safety Case delivery to your own bucket**

Transcript and Safety Case delivery is an option in Enterprise Frontier Safeguards (EFS, in beta) that sends a workspace's Transcripts and Safety Cases to a bucket in your own cloud account. Setup follows an order: confirm that the bucket can receive these files, and then select it for the workspace. The option covers both kinds of data at once. They land in the same bucket, and neither can be chosen alone.